**Acceptance test plan for enforcing file checks**

These tests apply to file checks, the beta Inference hooks feature for Claude Enterprise organizations. A file frame is the request that Anthropic sends to the organization's AI security server about a claude.ai upload.

**Preconditions:** **Check files** and **Enforce verdicts** are on, shadow mode is off, and uploads are inside the rollout percentage. Test files are under the size limit.

1. *Allow path.* Attach a spreadsheet in a chat. Anthropic checks the size limit, reads the sensitivity labels and sends a frame while the upload waits. Return `allow` within **File verdict timeout (ms)**. Expect the file to proceed as usual.
2. *Deny path.* Repeat with `deny`. Expect a refusal, with the file not stored and that upload not passed to Claude.
3. *Project documents.* Save one as a member, then have Claude Code or Cowork write one from that member's computer under the member's account. Both are covered.
4. *Code environment.* Have Claude save a spreadsheet to a project from the environment where it runs code. It's covered, but project documents that Claude writes there aren't.
5. *Text paths.* Paste text, use voice, and attach a code file in the unified Claude experience, where the app usually reads it itself. Text sent with the message gets no file check and can be stored before the server answers. Keep **Check prompts and tool calls** on, because only a prompt check can see it, perhaps partly or not at all when it's long. Denying an uploaded copy might not stop the text.

**Don't require a frame for:** files that Claude fetches or sends through a connector or moves from a linked computer, synced text such as Google Drive content, files from Slack, Microsoft Teams, Discord or email, and meeting content. These aren't checked, or aren't always checked.